`--side sales` and `--side purchasing` are options of the cold-start-interview skill in Anthropic's commercial-legal plugin (anthropics/claude-for-legal). Either one re-runs only the playbook section of the interview for that side and writes the answers to `### Sales-side playbook` or `### Purchasing-side playbook` in the practice profile. Practice setting, role, integrations, team details and the escalation matrix are side-agnostic and are not asked again. Afterward, the `**Active side:**` marker in `## Playbook` is set to `sales`, `purchasing` or `both`, reflecting whichever sides are populated.

```
/commercial-legal:cold-start-interview --side purchasing
```